A family office researcher understands what a cybersecurity firm sells. What she lacks is a picture of how the firm reaches buyers and how well each customer pays off.

The second half of Step 2 (Business Model Analysis) in the initiating-coverage skill's company research workflow covers both. The skill sits in the equity-research plugin of Anthropic's GitHub repository anthropics/financial-services.

Go-to-market, meaning how the company sells, is documented on four points: direct sales versus channel partners, sales cycle length, customer acquisition strategy and distribution model. Unit economics are identified through four measures: LTV/CAC (customer lifetime value relative to customer acquisition cost), gross margins, net revenue retention and payback periods. LTV/CAC carries a condition: it is included if available. She therefore records that ratio only when she can find it.